# Decision Guide: Diagnosing a Claude Code Plugin Agent That Triggers Badly

An agent file in a Claude Code plugin describes its triggers in two places: the `description:` field in the frontmatter, which the harness uses to decide when to dispatch the agent, and a "When to invoke" section of scenarios in the body. The agent triggering guide in the plugin-dev plugin (`triggering-examples.md`, in anthropics/claude-plugins-official) sorts triggering faults into three symptoms. Start from the one you see.

**The agent is not triggering.** Ask three questions:

1. Does the `description:` prose name the right trigger scenarios?
2. Do the body scenarios cover the phrasings the user really uses?
3. Is a more-specific competing agent winning the routing decision?

The guide's remedy has two parts. Add or expand scenarios in the body, and tighten the prose summary in `description:`.

**The agent triggers too often.** Ask two questions:

1. Are the trigger scenarios too generic, or do they overlap with other agents?
2. Does `description:` leave out when NOT to use the agent?

Here the remedy is to narrow the scenarios. If that is needed, also add a line beginning "Do not invoke when..." to `description:`.

**The agent triggers in the wrong scenarios.** One question applies: do the scenarios in the body match the agent's actual capabilities? Where they do not, rewrite them so they describe what the agent actually does.

The first two symptoms call for opposite edits, since one widens the scenarios and the other narrows them, and both lists ask you to consider other agents. All three fixes are changes to wording, which fits the guide's conclusion: "Reliable triggering comes from prose descriptions of the situations an agent should respond to."